**Architecture decision record: source-backed answers for an appliance help desk**

*Context.* Customers ask our assistant how to descale, reset or install their appliances. A retrieval step finds relevant passages from the product manuals, the practice known as retrieval-augmented generation (RAG), and Claude writes the reply. Support staff want to check where each instruction came from, and customers want to see the manual text itself. The assistant runs on the Claude API today, and a move to a cloud marketplace is under discussion.

*Decision.* We adopt the citations feature of Claude Platform. It is built for answering questions about documents: it returns the exact passages behind each claim, so answers can be verified and sources shown to users.

*Why not a prompt that asks for quotes.* The feature's pointers into our documents are guaranteed to be valid. Anthropic's evaluations found it significantly more likely than purely prompt-based methods to cite the most relevant quotes. The quoted passage arrives in `cited_text`, which is excluded from output tokens, so replacing prompted direct quotes might reduce cost. Enabling the feature does add slightly to input tokens.

*Document type.* Each retrieved chunk goes into its own plain text document, which lets a citation land on individual sentences inside the chunk. If we later want chunks left whole, or want to split them by our own rules, we will send them as custom content documents.

*Hosting.* The marketplace question does not block this decision. Citations is stable on the Claude API, Claude Platform on AWS, Amazon Bedrock, Amazon Bedrock (bedrock-runtime), Microsoft Foundry, and Claude Models on Google Cloud in both the Anthropic managed and Google managed forms. The feature is eligible for zero data retention (ZDR), and restrictions apply to Covered Models.